**Trying the `diff` mod in Claude Code**

The `diff` mod is a Claude Code plugin that adds `/diff`, a pane showing the session's uncommitted changes beside the transcript, with one row per changed file and the hunks beneath. It can be tried by starting Claude Code with the plugin's folder passed to `--plugin-dir`:

```sh
claude --plugin-dir /path/to/diff
```

Once the session is running, type `/diff` inside a git repository that has a modified file.